The lead developer of a public library's book-recommendation kiosk is writing a runbook for volunteers. Under "who to contact," the current draft says only "try one vendor, then the other."

A clearer rule exists for Claude Models on Google Cloud (Anthropic managed), the Claude API run by Anthropic and reached through a Google Cloud project. The type of problem decides the channel:

| Problem | Contact |
|---|---|
| Google Cloud account, access, billing | Google Cloud Support, https://cloud.google.com/support |
| Claude itself: models, API errors, rate limits | Anthropic Support, https://support.claude.com/en/articles/9015913-how-to-get-support |

The split mirrors who does what: Google Cloud handles access and billing, and Anthropic runs the API. With the table in the runbook, a volunteer sends a question about a charge to Google Cloud Support and reports an API error from the kiosk to Anthropic Support.